The "Thinking" section is an expandable area that appears above Claude's response in the Claude app when thinking is enabled. Clicking it reveals a summary of Claude's thought process and its problem-solving approach, and reviewing that summary can help you verify how Claude arrived at its conclusion. With thinking on, the app also displays a "Thinking" indicator whose timer shows how long Claude has been processing.